A coordinator at a tutoring company spends every Monday morning setting up video calls by hand, changing times when students reschedule and removing sessions that were cancelled. She asks the company's one developer whether a script could take over this work, and he wants a reference to start from.

The Zoom plugin has one. It is a partner-built Claude plugin for planning, building and debugging Zoom integrations, kept in Anthropic's knowledge-work-plugins GitHub repository, and it includes a use-case guide called "Meeting Automation." That guide covers using the Zoom REST API to create meetings, update their settings, manage participants and delete meetings without manual intervention, which matches the coordinator's list of chores.

The developer can find the guide in the repository at `partner-built/zoom-plugin/skills/general/use-cases/meeting-automation.md`. It opens with a `curl` quick start and continues with JavaScript examples built on `axios`.